**Q: My company moved us to Claude Desktop running on our own inference provider. Can I bring my claude.ai chats with me, or do I start from zero?**

You can bring them. Claude Desktop on third-party (3P), the mode that uses your organization's own inference provider, has an import feature that copies in your claude.ai conversations and projects. It also picks up tasks and Code sessions already on this machine from an earlier install. Everything goes into the local session store, so work you began on claude.ai can continue with your organization's provider.

Your administrator has to turn the import wizard on first, because it is off by default. For a claude.ai Team or Enterprise workspace, a workspace owner must also have enabled member data export.